Updating a single Workload Identity Federation resource through Anthropic's Admin API takes a `POST` to that resource's own path, and reading it takes a `GET` on the same path. The caller authenticates with an OAuth token that has the `org:admin` scope. For a registered OIDC identity provider, called a federation issuer, the path is `/v1/organizations/federation_issuers/{issuer_id}`. For a non-human identity, called a service account, it is `/v1/organizations/service_accounts/{service_account_id}`.